A payroll lead hears that a planned consultant is fine as a contractor for federal tax and asks company counsel whether that settles the matter for overtime and unemployment too. According to the worker-classification skill in Anthropic's employment-legal plugin, it may not. A classification can serve several legal purposes: federal payroll tax, FLSA wage/hour, state wage/hour, unemployment insurance, workers' compensation and benefits eligibility. The skill says these purposes are often governed by different tests and that the answers can diverge.

Claude therefore asks at intake which purposes the classification needs to serve. During research, the skill tells Claude to run each purpose on its own track, since the test that governs federal payroll tax may not be the one that governs state wage/hour, unemployment or workers' compensation. The payroll lead's tax answer covers only one of those tracks.